A university web administrator embeds guest lectures in a department page whose width changes with the visitor's window. He wants sharp video and a warning when the window is too small for it.

The HD Video Resolution guide in the partner-built Zoom plugin (Anthropic's knowledge-work-plugins repository) sets the resolution for the Zoom Meeting SDK in `ZoomMtg.init`:

```javascript
ZoomMtg.init({
  leaveUrl: 'https://your-site.com',
  disablePreview: false,
  videoResolution: '720p',  // or '1080p'
  success: () => {
    console.log('Init success');
  }
});
```

It pairs this with a responsive container:

```html
<div id="zoom-container" style="width: 100%; max-width: 1280px; aspect-ratio: 16/9;">
  <!-- SDK renders here -->
</div>
```

Resolution follows the rendered size, so the guide measures the element with `getBoundingClientRect()` and warns when the width is under 1280 or the height is under 720:

```javascript
const container = document.getElementById('zoom-container');
const rect = container.getBoundingClientRect();

if (rect.width < 1280 || rect.height < 720) {
  console.warn('Container too small for 720p - video will be downscaled');
}
```